**Q: I have Claude Code sessions going in four different directories. Do I really have to name the repo every time I add a task?**

No. Group agent view by directory, and dispatching sends your prompt to the directory of whichever row is selected. Agent view is the research-preview screen you open with `claude agents` to manage background sessions, and `Ctrl+S` switches its grouping between state and directory.

Once the list is grouped that way, select the group for the directory you want, type your prompt in the input at the bottom, and press `Enter`. The new session starts in that directory with no path retyped. Check which row is selected before you dispatch, because the selection determines the target in this grouping.